# Worked example: from a wrong answer to the summary in `cold-call-prep`

This illustration follows the instructions in the `cold-call-prep` skill, from the Law Student plugin in Anthropic's claude-for-legal repository. The skill rehearses a professor's in-class questioning on an assigned case, using the `socratic-drill` pattern of asking a single question and waiting for the reply.

**Question 1: who are the parties?** The student answers confidently, correctly and with sound reasoning. Under the skill's instructions, Claude acknowledges the answer and moves to Question 2.

**Question 2: what's the holding?** The student gets it wrong. The skill tells Claude to withhold the answer and ask a narrowing question that leads the student toward it, such as "What facts does the court rely on?" The student goes blank. For a stuck student the instruction is to narrow again: "Before we go to the holding — what's the procedural posture?"

**Question 3: what policy is the court protecting?** The student hedges between two possibilities.

**The summary.** Step 4 of the skill produces a markdown report whose heading has the form `# Cold-Call Prep — [case] — [date]`. It states how many questions were drilled and sorts them into three groups:

| Group | Definition | This session |
|---|---|---|
| Strong | Confident and right | Question 1 |
| Shaky | Guessed or hedged | Question 3 |
| Missed | Didn't know | Question 2 |

Because the shaky answer concerned policy, the summary's conditional advice applies: "read the dissent again — that's usually where policy questions come from". The claim that policy questions usually come from the dissent is the skill's own.